**Q: We ship two products on Zoom and I was going to share one generic pass/fail rule for Probe SDK results across both. That's the recommended approach, isn't it?**

No, the advice points the other way. The probe-sdk skill in the Zoom plugin for Claude, a partner-built plugin in the anthropics/knowledge-work-plugins repository, advises keeping the readiness policy product-specific and versioned. A readiness policy is the set of rules that turns Zoom Probe SDK results into a join decision. The skill's example of a version label is `policy_version=2026-02`. It also goes beyond pass or fail: it recommends defining explicit thresholds per output signal, with the three levels `allow`, `warn` and `block`, for network, audio and video outcomes.